**Seeing which Claude Code subagents are live**

Live subagent instances became easier to find over two Claude Code releases. In 2.1.97, agent types that had live instances were marked with `● N running`. Release 2.1.98 followed with tabs: Running lists the live subagents, and Library offers the Run agent and View running instance actions. Both changes were made to the `/agents` command.